**What Claude Tag read-only mode does and does not lock**

Claude Tag read-only mode limits the manual changes that people make in claude.ai and Slack. It matters to teams that manage Claude Tag through the Claude Tag API, which is in beta, uses the beta header `experimental-claude-tag-2026-10-21`, and is offered only to Claude Enterprise organizations.

The mode sorts manual changes into refused and allowed. A refusal holds for everyone, so an organization owner is turned away just like any other person. An allowed change goes through, and because the later change wins, it can overwrite a value that was set earlier through the API. When the mode is off, people can replace any setting and any Bundle attachment. A Bundle is a package of access for Claude that holds things such as instructions, repositories and credentials.

The rules for settings apply at four kinds of places: channels, group direct messages, workspaces, and the Slack defaults, meaning Claude Tag's **Slack** page in claude.ai. Two settings are refused with no exception: `enabled`, which controls whether Claude is on, and `guest_policy`, the guest policy.

Other settings stay open. Reply mode (`reply_mode`) can still be changed by hand. A Claude Tag setting that the API doesn't manage can be changed by an organization owner, and also by other people who are able to save it on a channel.

As an illustration, suppose a script sets both `guest_policy` and `reply_mode` on a channel while the mode is on. A person who later tries to edit the guest policy in claude.ai is refused. A person who changes the reply mode succeeds, and that newer value replaces the one the script wrote.